Net debt, as the dcf-model skill in Anthropic's anthropics/financial-services repository defines it, is total debt less cash and equivalents. Its sign decides how it is treated when moving from enterprise value (EV) to equity value. A positive figure is subtracted from EV and reduces equity value. A negative figure is a net cash position, which is added to EV and increases equity value.

```
Net Debt = Total Debt - Cash & Equivalents
```